To see website traffic and conversions broken down by landing page, campaign and source, a Claude user can have Google Analytics 4 data read through Hermoso, together with queries and pages from Google Search Console and Keyword Planner search data. Within Hermoso AI's Hermoso Ads Reporting plugin, this website side is handled by the component named `site-analytics`.